Workflow runs are part of Claude Managed Agents, and their status is beta. A workflow run is the execution of a program that an agent writes to run many agents and combine what they return. The beta header is `managed-agents-2026-04-01`. Three platforms offer the beta: the Claude API, Claude Platform on AWS, and Claude Models on Google Cloud (Anthropic managed).